**Q: I'm new to MCP. Out of everything in the protocol, how did Roots, Sampling and Logging end up being the ones deprecated?**

According to SEP-2577 (created 2026-04-14), a core contributor meeting identified them as the Model Context Protocol features with the weakest adoption-to-complexity ratio, meaning little use relative to the complexity they add. Two further points supported the choice. Each of the three has viable alternatives outside the protocol. And none is critical to the interaction model that defines MCP, which is built on resources, tools and prompts. For orientation: Roots gives servers guidance about which directories or files to operate on, Sampling lets servers request LLM completions through the client, and Logging carries log messages from server to client.